A cycling-gear shop is rebuilding its Kubernetes cluster from scratch and plans to point the new install of its returns agent at the same PostgreSQL database. The database lives outside the cluster's agent namespaces, so the developer assumes that nothing needs saving.

The database does survive an uninstall of self-hosted Claude Managed Agents. The Secrets needed to use it again don't, because the uninstall deletes the `cma` and `cma-server` namespaces with all their Secrets. Before starting, the developer copies these values out of the `cma-server-db` and `cma-server-keys` Secrets:

- The database password
- The encryption key
- Any earlier keys in `CMA_STORE__CREDENTIALS_ENCRYPTION_KEYS_RETIRING`

One setting changes where to look. If the server values file has `earlierNames: true`, those two Secrets go by earlier names, which must be found first.